**Q: I've supervised clinics for years. Am I right that the jurisdiction questions in the legal-clinic setup affect deadlines as well as how filings look?**

Yes. In Anthropic's legal-clinic plugin, the jurisdiction answers feed four commands: `/draft`, `/research-start`, `/memo` and `/deadlines`. The skill's explanation is that jurisdiction determines filing formats, research scope and default deadline calculations.

Part 2 of the `/legal-clinic:cold-start-interview` skill captures three things. The first is the state, which drives jurisdiction-aware matters such as eviction timelines, protective order procedures and filing formats. The second is the primary court or courts, meaning the county or district court where cases land most often. The third is any local rules or standing orders that diverge from state defaults.